`pauses := 0` sits above the `for` statement in Anthropic's sample manual tool loop for the Claude Go SDK, so its value survives from one request to the next. Each response that stops with `pause_turn` (a server-side tool at its iteration limit) adds one, and the program aborts when `pauses > 5`. A response with any other stop reason reaches `pauses = 0`. The limit therefore applies to resumes in a row, five at most.

```go
pauses := 0
for {
    // ... request, append, print ...
    if resp.StopReason == anthropic.StopReasonPauseTurn {
        pauses++
        if pauses > 5 {
            log.Fatal("turn still paused after 5 resumes")
        }
        continue
    }
    pauses = 0
    // ...
}
```